Stacking is the rule for Claude prompt caching's multipliers on cache writes (1.25x base input for a 5-minute lifetime, 2x for 1 hour) and cache reads (a fraction that varies by model). They apply on top of other pricing modifiers, including the Batch API discount, long context pricing and data residency. For a model priced by prompt length, such as Claude Haiku 5.5 with separate rates up to and over 100,000 tokens, both cache reads and cache writes are counted in the request's prompt length.